# Annotated commands: a fresh certificate authority for `cma-egress`

On Kubernetes, the egress gateway of self-hosted Claude Managed Agents (the `cma-egress` proxy between sandboxes and the internet) uses a certificate that is valid for 825 days. Renewal reruns the whole install step "Create the certificate authority and the gateway key", so the `egress-ca.key` deleted at install time isn't needed. Renew only while no session is running, and use OpenSSL 3.0 or later.

The single difference from installation is the suffix `--dry-run=client -o yaml | kubectl apply -f -` on all four `kubectl create` lines:

```bash
(umask 077 && openssl req -x509 -newkey ec -pkeyopt ec_paramgen_curve:P-384 -pkeyopt ec_param_enc:named_curve -nodes -days 825 \
  -subj "/CN=cma-server egress gateway" \
  -addext "basicConstraints=critical,CA:TRUE,pathlen:0" \
  -addext "keyUsage=critical,keyCertSign,cRLSign" \
  -addext "subjectKeyIdentifier=hash" \
  -keyout egress-ca.key -out egress-ca.crt)
kubectl -n cma create secret tls cma-egress-ca --cert=egress-ca.crt --key=egress-ca.key --dry-run=client -o yaml | kubectl apply -f -
kubectl -n cma-server create configmap cma-egress-ca --from-file=ca.crt=egress-ca.crt --dry-run=client -o yaml | kubectl apply -f -
GATEWAY_KEY=$(openssl rand -hex 32)
printf %s "$GATEWAY_KEY" | kubectl -n cma create secret generic cma-egress-gateway-key --from-file=gateway-key=/dev/stdin --dry-run=client -o yaml | kubectl apply -f -
printf %s "$GATEWAY_KEY" | kubectl -n cma-server create secret generic cma-egress-gateway-key --from-file=gateway-key=/dev/stdin --dry-run=client -o yaml | kubectl apply -f -
unset GATEWAY_KEY
```

Delete the new `egress-ca.key` afterward, since its holder can impersonate any website to your sandboxes. Two restarts complete the renewal, the first for the servers and the second for the gateway:

```bash
kubectl -n cma-server rollout restart deployment -l anthropic.com/role=server
kubectl -n cma rollout restart deployment/cma-egress
```

To check the gateway, create a session with a credential's vault. For a `GITHUB_TOKEN` credential listing `api.github.com`, have the agent run `printenv GITHUB_TOKEN`, which should print a placeholder starting with `cma_ph_`. Then `curl -sS -H "Authorization: Bearer $GITHUB_TOKEN" https://api.github.com/user` should print the profile of the token's GitHub account.